**Why token usage can exceed the limit in Claude Desktop on 3P**

A user's consumption can land above the configured token limit because Claude, on Claude Desktop 20.12914.0 or later, wraps up the answer in progress and its steps before halting ahead of the next model request. No such grace is given over SSH or in WSL, in the same user's other chats and sessions, when a further message of theirs is queued, or when background work is running; Claude halts at once there. The limit in question comes from the `inferenceMaxTokensPerWindow` key.